**It feels natural to put my system reminder right after the compaction block, before the recent turns, so Claude reads it first. Is that fine?**

That placement costs you the thinking in those recent turns. On models with preserved thinking, such as claude-mythos-5-2, a `role: "system"` message positioned before the kept turns (the turns following the compaction block), or between them, invalidates every kept thinking block that comes after it. Directly after the compaction block, it sits ahead of all the kept turns, so all of their thinking is affected.

Move the reminder to the end: compaction block, kept turns, your new `user` message, then the `role: "system"` message. This applies to Claude API compaction, which is in beta under the `compact-2026-09-04` header.